When a streaming response from your model provider completes and contains no usable data, Claude Code finishes the turn by re-sending that request in non-streaming form. Before v2.1.239 this fallback was silent. From v2.1.239 on, Claude Code reports it, though only in interactive sessions and only one time in each session. The warning opens with this text:

```text
Streaming response ended before any complete data was received. Retrying without streaming.
```